Calls to hold a key, hover, execute JavaScript or press a key in the Claude Messages API browser toolset are all represented with the same six fields. The values `type: "tool_use"` and `toolset_name: "browser"` are fixed, `id` follows the pattern `^[a-zA-Z0-9_-]+$`, and `caller` is a `ToolUseCaller`. What differs is the `name` and the type of the `input` object. Each `name` maps to its own block type:

```
"hold_key"          BrowserHoldKeyToolUseBlock
"hover"             BrowserHoverToolUseBlock
"javascript_exec"   BrowserJavaScriptExecToolUseBlock
"key"               BrowserKeyToolUseBlock
```